**Q: I teach 7th grade science in Ohio. Do I have to wait for my district to buy Claude, or can I get it free on my own? And does the free offer expire?**

You don't have to wait for the district. Claude for Teachers is free for verified US K-12 educators through July 30, 2028, and there are two ways in. You can sign up as an individual teacher, or your school or district can set up an organization that covers everyone on staff. The offer is free on both routes, and the July 30, 2028 date applies to both. The condition is that you are a verified K-12 educator in the US.